**An agent read can hold more than you sent (Claude Managed Agents)**

The read of a Claude Managed Agents agent is not guaranteed to mirror the request that defined it. It can include fields you never supplied, along with default values. That makes equality between the whole returned object and your local definition a poor test of whether an update is due. Walk through the fields you set, compare each with its counterpart in the read, and leave the rest out of the decision.